Which machine did the agent's sandbox actually land on? A developer at a ferry operator, whose agent builds crew timetables, has been opening pods one at a time to find out. The install is self-hosted Claude Managed Agents with sandboxes under `runc`, the standard container runtime used when nodes can't run gVisor or Kata.

One command gives the answer. After running a session so that a sandbox starts, she lists the sandbox pods:

```bash
kubectl -n cma get pods -l anthropic.com/role=sandbox \
  -o custom-columns=NAME:.metadata.name,RUNTIME:.spec.runtimeClassName,NODE:.spec.nodeName
```

If the setup is right, the session's pod has `runc` in the `RUNTIME` column and one of the reserved sandbox nodes in the `NODE` column. Placement deserves the look, since agents' commands share the node's kernel under `runc`, and a kernel flaw can give an agent control of every pod on that node.